Priya maintains a set of automated agent jobs for a logistics company. One of them, a report nobody reads anymore, is due to be retired, and she needs the right call for her cleanup script.

If that job runs as a deployment in Claude Managed Agents, a beta part of the Claude API, the call she wants is Archive Deployment. A deployment is a configured instance of an agent, tied to its environment, credentials, initial events and an optional schedule. Archiving one takes a POST request to this path:

```
POST /v1/deployments/{deployment_id}/archive
```

The only path parameter, `deployment_id`, is a string that uniquely identifies the deployment to archive. For a deployment whose ID is `depl_011CZkZcDH3vPqd7xnEfwTai`, Priya's script posts to `/v1/deployments/depl_011CZkZcDH3vPqd7xnEfwTai/archive`. The ID in that position belongs to the deployment, not to the agent it runs.